**I'm curious what Claude actually pulls out of a standard's progression in the check-for-understanding skill. Is it just a list of earlier standards?**

It is more than that. From the Learning Commons Knowledge Graph progression results, the k12-check-for-understanding skill (anthropics/k12-teacher-skills) has Claude extract three things. Prerequisite understanding is what a student must already have; Claude keeps the specific prior standard codes because the teacher guide routes prerequisite-gap responses to a named one. The standard's unique demand is what a student learns at this grade that they didn't know before and won't yet formalize later. The on-grade versus off-grade error line separates errors that signal a prerequisite gap from errors that signal an on-grade confusion, and the skill has Claude decide it at this stage rather than at write-up time.